**Finding the Ruby SDK release for a Managed Agents feature**

Session errors about reaching a tool use limit or a compaction limit have their own types, `tool_use_limit_reached_error` and `compaction_limit_reached_error`, which the Anthropic Ruby SDK added in 2.4.0 on 2026-11-02. Configuring several agents together, using workflows and filtering threads by status in Managed Agents arrived on 2026-10-09 in 1.78.0. An agent's execution identity, `execution_identity`, followed on 2026-10-14 in 1.79.0. URL sources for the Managed Agents `web_fetch` tool config, named `url_sources`, came earliest, on 2026-10-07 in 1.77.0.